Repair estimates for a chain of auto shops are drafted with Claude, and the chain's developer wants that workspace tied to a key that the company controls. He rereads the key's permissions several times, because attaching keeps ending with this text:

```text
CMEK keys can only be attached to workspaces in this organization that have inference data retention enabled.
```

CMEK stands for customer-managed encryption keys, and this refusal points at the workspace's retention mode. It shows that the organization uses legacy zero data retention (Legacy ZDR), while a key needs a workspace that retains data.

The order of steps matters on Claude Platform. First he switches the workspace to **Standard data retention**. Then he attaches the key to that workspace.